`ANTHROPIC_WORK_SECRET` and `ANTHROPIC_ENVIRONMENT_KEY` differ in reach on a Claude Managed Agents self-hosted environment. The first is filled from `work.secret` and is the per-session credential for the worker inside a container, memory stores included. Give it only to the sandbox serving that session, and never log it. The second opens every session in the environment, so it must not enter the container. Secret-only operation needs `ant` CLI 1.32.0, Python SDK 1.5.0, TypeScript SDK 0.125.0 or Go SDK 1.72.0, or later.